**Sign-in renewal behind a gateway: Claude Code before and after v2.1.359**

Where Claude Code renews a sign-in made without an API key depends on the version. From v2.1.359 onward, the renewal goes to `platform.claude.com`. Through v2.1.358, Claude Code asks the organization's LLM gateway to handle it, which fails when the gateway does nothing but serve models. The remedy is an update to v2.1.359 or newer. Users whose release channel still lacks it can override the sign-in by configuring a credential that the gateway accepts. On the older versions the failure appears as `User OAuth refresh failed (HTTP 404)`.